An operations lead at a research shop is writing a cheat sheet for analysts who keep asking what to type when they want a pre-open briefing drafted. The earnings-reviewer plugin in Anthropic's repository anthropics/financial-services contains the morning-note skill, which drafts short notes on overnight developments, trade ideas and key events for the stocks an analyst covers. The description at the top of its SKILL.md lists six trigger phrases: "morning note", "morning meeting", "what happened overnight", "trade idea", "morning call prep" and "daily note". Her cheat sheet can reproduce that list as written. An analyst who asks Claude "what happened overnight" in his sector is using one of the triggers, and so is a colleague who asks for "morning call prep" before the 7am meeting that the skill is designed for.